**Migrating an older backdrop mod**

A Claude Code mod that sets a backdrop in the Desktop app's Code tab, on v2.1.319 or later, does so with `$.theme.set`, and it removes one with `$.theme.clear()`. The clearing call takes off a backdrop no matter which mod set it. Older code needs two edits: the setting form `$.ui.backdrop({ id: 'your-backdrop' })` becomes a `$.theme.set` call, and the clearing form `$.ui.backdrop(undefined)` becomes `$.theme.clear()`. Version 2.1.319 removed `$.ui.backdrop` entirely.